Connectors let Claude Cowork work directly with a user's tools; the user adds one per tool and controls permissions and access. Three connectors serve the task of repurposing a webinar. HubSpot lets Claude read published blog posts so the new draft matches the live voice and structure. Google Drive, which is optional, lets Claude write long-form drafts to Docs for review and pull brand assets from Drive. Notion, also optional, lets Claude read the content calendar so that the chosen angles don't duplicate what is already scheduled.